**Agent Proxy protocol support in Anthropic-hosted Claude Tag**

Agent Proxy, which carries Claude Tag's requests to connected services, handles only HTTP and HTTPS in an Anthropic-hosted environment. As a result, a service that can be reached solely over some other protocol can't be connected. SSH is one such protocol, and a database's native wire protocol is another. Placing an HTTP API in front of the service gives Claude Tag a route that Agent Proxy can carry.